**I'm tired of typing `--agent code-reviewer` whenever I open this repo in Claude Code. Can the project remember it? And could I still switch agents now and then?**

Set the `agent` key in the project's `.claude/settings.json`:

```json
{
  "agent": "code-reviewer"
}
```

That makes `code-reviewer` the default for sessions in the project, so the whole session runs as that subagent without the flag.

Switching is still possible, because the `--agent` CLI flag overrides the `agent` setting when both are present. With the setting above in place, this command starts the session as the built-in `Explore` subagent instead:

```bash
claude --agent Explore
```